**When SSH sessions fail after the 2026-11-24 Claude Desktop update**

An updated computer that couldn't start or reach a Code session on an SSH host after 2026-11-24 could be facing a host with outdated software. This risk applied where administrators install Claude Code or the SSH helper on hosts by hand or serve them from their own mirror. The host needed SSH helper edb2ad3a106edb03d3c0ac4bde42f95ac690d975 and Claude Code 2.1.331, both added ahead of the update. These were the requirements of Claude Desktop v7.37095.0, whose bundled Claude Code was also 2.1.331.